**Comparison: `/process-doc` alone and with connectors**

The process-doc skill, defined in `operations/skills/process-doc/SKILL.md` in Anthropic's GitHub repository anthropics/knowledge-work-plugins, is part of the Operations plugin. Its job is to document a business process as a complete standard operating procedure (SOP), including flowcharts and a RACI matrix, which lists who is Responsible, Accountable, Consulted and Informed. The plugin's README says that all of its commands work standalone and gain more from MCP connectors, which link the plugin to a team's other tools.

Standalone, the skill works from what the user provides. That can be a description of the process, existing documents pasted into the conversation, or just the name of the process, in which case the skill has Claude ask the right questions. The skill then directs Claude to write the complete SOP.

Two kinds of connector add instructions, and the skill names each by a placeholder.

| Connector placeholder | First added instruction | Second added instruction |
|---|---|---|
| `~~knowledge base` | Search for existing process documentation to update rather than duplicate | Publish the completed SOP to the user's wiki |
| `~~project tracker` | Link the process to related projects and workflows | Create tasks for process improvement action items |

The two connectors deal with different things. The knowledge base instructions concern the document itself: finding what has already been written and placing the finished SOP in the wiki. The project tracker instructions concern the work around the process, namely the projects and workflows it relates to and the tasks that follow from improvement ideas. Each pair of instructions applies only when that connector is connected. For unfamiliar placeholders, or to check which tools are connected, the skill points to CONNECTORS.md.